**A colleague told me the Elicit plugin for Claude only searches a few million papers. Is that right?**

No, that figure is far too low. The Elicit listing on the Claude marketplace says the plugin gives access to a corpus of over 125 million academic papers. A corpus here means the collection of papers that the plugin searches across. The number is the listing's own claim, and it is worded as a lower bound, "over 125 million academic papers," rather than an exact count. When you use Elicit to look for relevant literature with a natural language query, that is the size of the collection the listing says is available to you.